**Q: I've done comp work for years, and I'd guess Anthropic's /comp-analysis skill just keys on job title and city. Is that all it considers?**

It considers more than that. The skill, part of the HR plugin in anthropics/knowledge-work-plugins, names five key variables that affect compensation. Role covers function and specialization. Level covers IC (individual contributor) levels and management levels. Location covers geographic pay adjustments. Company stage is framed as startup vs. growth vs. public. Industry is framed as tech vs. finance vs. healthcare. Title and city map roughly to role and location, which leaves level, company stage and industry as the three variables missing from your guess.